**An unanswered `ask` in event history (Claude Managed Agents beta, Ruby SDK)**

An `ask` is a tool call whose `evaluated_permission` paused it for your decision. If `client.beta.sessions.events.list(session.id)` turns one up during a reconnect, and it has neither a confirmation nor a result, it still has to be answered. Calls that pause later on the live stream need answers too. Deny when the run is unattended, and never allow all of them wholesale.

```ruby
# past is a tool-use event from history with no confirmation and no result
client.beta.sessions.events.send_(
  session.id,
  events: [{
    type: "user.tool_confirmation",
    tool_use_id: past.id,
    result: approve(past) ? "allow" : "deny" # approve is written by you
  }]
)
```